Two engineers at a bike-share company disagree during a code review. Their tool summarizes mechanics' repair notes with Claude Sonnet 5. One assumes that the model name in the request always points to one fixed version, while the other suspects that some names can move. Neither can cite a rule.

Claude Platform settles naming questions on its "Model IDs and versioning" page, which explains how model IDs, aliases, and pinned snapshots work:

https://platform.claude.com/docs/en/about-claude/models/model-ids-and-versions

A model ID is the string that identifies a model on a given platform. For Claude Sonnet 5, a legacy model that is still available, the ID varies:

- Claude API, Microsoft Foundry, Claude Platform on AWS, and Claude Models on Google Cloud (Google managed or Anthropic managed): `claude-sonnet-5`
- Amazon Bedrock: `anthropic.claude-sonnet-5`
- Amazon Bedrock (bedrock-runtime): `global.anthropic.claude-sonnet-5`

The engineers should read the versioning page before deciding which kind of name their code relies on.